**What `--retire-at` does at the retire time**

`--retire-at <epoch-seconds>` triggers three steps on a Claude Code self-hosted runner when the given time arrives. First, the runner stops taking new work. Second, it releases each active session through the release path that `--release-idle-session-min` also uses, so the session resumes on a fresh runner when the user sends their next message. Third, it exits 0 after all of its sessions are released. Self-hosted environments, where runners execute cloud sessions on your hosts, are in public beta on Team and Enterprise plans.